**User prompts** is one of the **Content capture** checkboxes in Cowork monitoring, the OpenTelemetry export available on Team and Enterprise plans. It adds user prompt text to events and matches the `userPrompts` category of the per-device `otlpContentCapture` key. The checkbox is linked to another: selecting it also selects **Claude's responses**. After the selection is saved, clearing **User prompts** leaves **Claude's responses** selected.